**Long documents are our bottleneck. Can I see how much input budget the Claude API has left for us mid-run?** *We summarize big files, so prompts are large and replies are short.*

Yes, through three response headers dedicated to input tokens. `anthropic-ratelimit-input-tokens-remaining` is the one to watch: it reports how many input tokens are left before you're rate limited. The figure is rounded to the nearest thousand, so leave some margin when you compare it with the size of your next document.

For context, `anthropic-ratelimit-input-tokens-limit` holds the maximum input tokens allowed within any rate limit period. And `anthropic-ratelimit-input-tokens-reset` carries an RFC 3339 timestamp marking when the input token limit is fully replenished.